`defer_loading`, which holds tool definitions back until tool search loads them, left accuracy in the same range in Anthropic's test on an earlier Claude model. The issue-triage agent had its own two tools plus real definitions taken from public MCP servers, up to 502 tools in total. Whether the extras were deferred or fully loaded, the model never called a wrong tool. At that scale, the price of unused definitions was money and not correctness.